List Eligibility Lists is an endpoint in the Claude API's beta User Profiles API, the API in which platforms register their end customers. It lists the versions of the eligibility list that the `policy` parameter names, ordered newest first.

```
GET /v1/user_profiles/eligibility_lists
```

Access is limited: only platforms that Anthropic has approved for this can call it.